More time with customers for sales reps and a defensible forecast for their managers are the two results Anthropic promises when Claude takes over the tedious preparation behind each deal. Reps, by Anthropic's account, recover time weekly to spend on customers and on closing. This pitch appears under the headline "More pipeline, less prep work" on Anthropic's solutions page called Claude for sales.